Reviewing a design for running untrusted code, a team lead spots a possible hole. If the sandbox's rules can be updated through an open pipe, could the confined program grab that pipe, read the updates or grant itself more access?

In Anthropic's Sandbox Runtime (srt), the sandboxed command does not receive the descriptor passed with `--control-fd`, the option for sending config updates during a run.

```bash
srt --control-fd 3 -- npm test
```

On macOS and Linux, srt points that slot at `/dev/null` for the command. In this example `npm test` finds `/dev/null` at descriptor 3, so nothing inside the sandbox can read the updates or write a config of its own. Windows works differently: the command is spawned with the three standard streams alone, so the control descriptor is not among those it is handed.